**I've never picked a storage location for our agents on Claude Platform on AWS. Did I skip a setup step?**

You didn't miss anything, because there is no choice to make. The setting you're describing is workspace geo, which governs where data is stored at rest and where endpoint processing such as code execution happens. On Claude Platform on AWS it is not configurable, and Claude Managed Agents sessions on that platform run with a workspace geo of `"us"`. That is currently the only available workspace geo value in any case.

Workspace geo is independent of inference geo, which decides where the model runs. For an agent, that second setting is the `inference_geo` value pinned in its model configuration.